**The handoff from an agent to a custom tool**

When the model in a Claude Managed Agents session asks for a custom tool such as `list_issues`, the current turn closes and the application takes over. The session tool runner, part of the Anthropic SDK, executes the tool and returns its result through `sessions.events.send`. OpenTelemetry records the work that follows as a new turn span beneath that send request's span. The earlier turn span is recognizable by its stop reason, `requires_action`.